**A notification arrives after a successful response**

A developer building a device-recovery portal for a hotel chain signs a manager out of Claude and receives a 200. Seconds later, the manager's old phone still shows a Claude notification, and the developer suspects a bug.

The timing is consistent with how the beta Admin API sign-out works for Claude Enterprise organizations. `POST /v1/organizations/users/{user_id}/sign_out` removes the push-notification registrations that Claude holds for the person's phones, desktop apps, and browsers. That removal runs asynchronously: it usually completes within a minute, and in rare cases it takes longer.

The same request clears the record of browsers where the person chose to skip Claude's two-step verification, so the next sign-in on those browsers asks for the second step again.

A 200 confirms neither of these two steps. The portal's success screen should therefore avoid reporting either one as verified.